**How to raise and close an NCR with ncr-writeup**

The ncr-writeup skill in Anthropic's Claude for Manufacturing plugin writes nonconformance reports (NCRs), the formal records that something failed its requirement.

**Start it in plain language.** The skill's description lists requests that should bring it in: "write up this nonconformance," "we found bad parts," "raise an NCR," "the inspector rejected this lot," and "a customer is complaining about a part." Asking to close one by reference, as in "close NCR-2026-0141," also counts.

**Expect this sequence.** The quick start has Claude do the following:

1. Capture the finding in structured form.
2. Cite the requirement.
3. Scope the suspect quantity and show the reasoning.
4. Locate the parts across all five locations.
5. Recommend containment per location, ordered by urgency.
6. Search prior NCRs and CAPAs (corrective and preventive actions).
7. Draft an escape notification if parts are at a customer.
8. Write the register row.

**Supply the requirement document.** A requirement comes from a drawing, a spec, a standard clause or a customer PO flow-down. If none can be located, the skill tells Claude to flag the NCR as blocking and never to assert or invent one.

**Close it yourself.** Each NCR gets a row in the site's Quality Register of open NCRs, under this key:

```
<site>_<ncr_ref>
```

Closing is the user's decision. Once told to close an NCR, the skill sets that row closed and republishes.